More agent sessions are started by automations than by people at Ramp. This comparison introduces an interview in which Anthropic's Boris Cherny, who created Claude Code, spoke with two Ramp technical staff, Chief Technology Officer Rahul Sengottuvelu and Staff Software Engineer Austin Ray. It is given as a description of Ramp at the time of the piece, using the word "now," and it comes from the Ramp episode of Office Hours with Boris Cherny.